Yesterday `terraform plan` worked; today, minutes after you signed in for a research organization, Anthropic's Terraform provider refuses to go on. Check whether that sign-in was `ant auth login --profile research`. Every login becomes the active profile, so a default Claude API provider block with no alias and no `profile` argument picks up the research credential, whose organization isn't the one the block expects. The exception is when an environment variable earlier in the lookup order supplies the credential. Running `ant profile activate default` switches the block back to your usual login.